When a skill was last updated, and when it was first created, can both be read in Terraform through the beta provider `anthropics/anthropic`. Each time arrives as a String in ISO 8601 format, and a configuration can read the values but not assign them. On the `anthropic_skill` data source, the last update is found in `updated_at` and the creation time in `created_at`.

```hcl
output "skill_updated_at" {
  value = data.anthropic_skill.example.updated_at
}
```